**`echo.tool_use_id` and `echo.result` (Managed Agents, Rust SDK)**

`UserToolConfirmation(echo)` is the server's echo of a confirmation in a Claude Managed Agents (beta) stream. `echo.tool_use_id` identifies the call and `echo.result` holds the decision. A Rust client stores each custom tool call that it allowed in a map under `call.id`, removes the matching entry when the echo arrives, and runs the tool only if an entry was there and the result is `BetaManagedAgentsUserToolConfirmationResult::Allow`.

```rust
// Decision = BetaManagedAgentsUserToolConfirmationResult,
// Event = BetaManagedAgentsStreamSessionEvents; run_custom_tool is your function
Event::UserToolConfirmation(echo) => {
    if let (Some(call), Decision::Allow) = (approved.remove(&echo.tool_use_id), echo.result) {
        let output: String = run_custom_tool(&call.name, &call.input);
        // send user_custom_tool_result(&call.id, output)
    }
}
```